A developer who needs today's binding rules for how a Model Context Protocol (MCP) client installs local servers should consult the current MCP specification and its changelog. The accepted design behind client consent for local installation is preserved separately, as a historical record that is not updated when the protocol later changes. That record is Den Delimarsky's Standards Track proposal of 2025-07-22, "MCP Client Security Requirements for Local Server Installation," which is numbered SEP-1024 and holds Final status.